**Cache the document, not the citations, in the Claude API**

Citation blocks that appear in Claude API responses are not directly cacheable, but the documents they point to are. Someone sending many questions about one lengthy handbook can cache the handbook, keep getting cited answers, and let subsequent requests benefit from the cached content. This Python SDK call to `claude-opus-5-6`, where `long_document` is the handbook text, applies prompt caching by setting `cache_control` on the top-level document block:

```python
client = anthropic.Anthropic()

response = client.messages.create(
    model="claude-opus-5-6",
    max_tokens=1024,
    messages=[
        {
            "role": "user",
            "content": [
                {
                    "type": "document",
                    "source": {
                        "type": "text",
                        "media_type": "text/plain",
                        "data": long_document,
                    },
                    "citations": {"enabled": True},
                    "cache_control": {"type": "ephemeral"},
                },
                {"type": "text", "text": "What does this document say about API features?"},
            ],
        }
    ],
)
```